Splitting a long set of Claude Code instructions across several files does not lighten what Claude reads when it starts. Every referenced file gets expanded in place at launch, so the split version loads the same material as the single large one. The feature behind this behavior is the CLAUDE.md import, a line in the CLAUDE.md guidance file such as `@.claude/conventions/workflow.md`. Use imports for tidiness and do not count on them to shrink the load.